Will requests to `claude-opus-5-5` keep working for now? They will, because the model is still available and won't be retired sooner than September 22, 2027, one year after its release on September 22, 2026. A newer model, Claude Opus 5.6, has become the current Opus model in the meantime. A model in this position, available but with a successor to consider, is what Claude Opus 5.5's status of "Active (legacy)" describes.